Header handling disappears from your code when you manage Claude Enterprise members, invites, groups or roles through the SDK or the `ant` CLI. Put the Admin API key in the `ANTHROPIC_API_KEY` environment variable, and these tools send it along with the API version header. The requirement itself still stands: each request must state its version in `anthropic-version`, so anyone calling the endpoints directly over HTTP has to include that header on every call.